**How to move a local setup off the deprecated Dynatrace MCP Server**

These steps suit a developer who has been using the Dynatrace MCP Server plugin from the Claude marketplace in local development.

1. **Confirm the status.** The plugin provides access to Dynatrace logs, metrics, problems and vulnerabilities by way of DQL and Dynatrace Intelligence, but its listing is tagged [DEPRECATED] and warns that the package is no longer maintained.

2. **Check that the setup counts as local development.** Claude Code, IntelliJ, Cursor and VS Code are the examples that the listing gives for this category.

3. **Note which DQL tools the workflow calls.** The deprecated server has four with DQL in the name:
   - `generate_dql_from_natural_language`
   - `verify_dql`
   - `execute_dql`
   - `explain_dql_in_natural_language`

4. **Note which lookup tools it calls.** For environment and observability data, the server's tools include these six:
   - `get_environment_info`
   - `find_entity_by_name`
   - `list_problems`
   - `list_exceptions`
   - `list_vulnerabilities`
   - `get_kubernetes_events`

5. **Go to the recommended successor.** For local development, the listing says to migrate to Dynatrace-for-AI + dtctl and gives the address https://github.com/Dynatrace/dynatrace-for-ai/.

6. **Compare the notes with what the successor offers.** The marketplace listing names the migration target but does not map old tool names to new equivalents, so the record from steps 3 and 4 serves as a checklist. A developer whose work depends on `execute_dql` and `list_problems`, for example, would look for how those two jobs are done with Dynatrace-for-AI + dtctl.